If you have just changed some files and want Claude Code to check them for problems of efficiency, quality and reuse, and then apply the fixes, there is no need to write your own workflow for it. Every install of Claude Code includes a bundled skill (a packaged workflow called with a slash) that does this, and its name is `/simplify`.